Sofia, a technical writer on Ubuntu, uninstalled Claude Code and then spotted its hidden folders in her home directory and in a documentation project. She wants those cleared too. Removing Claude Code's configuration files is its own step, and on macOS, Linux, or WSL it takes four commands:

```bash
# Remove user settings and state
rm -rf ~/.claude
rm ~/.claude.json

# Remove project-specific settings (run from your project directory)
rm -rf .claude
rm -f .mcp.json
```

The first pair clears user settings and state. The second pair must be run from inside the project directory.

This deletes all her settings, allowed tools, MCP server configurations, and session history. If the VS Code extension, the JetBrains plugin, or the Desktop app is still installed, it recreates `~/.claude/` when it next runs, so she uninstalls those first.